An agency consultant named Marcus is preparing a one-slide summary for a client that makes kitchen appliances. The client wants its brand to appear more often when people ask AI tools what to buy, and it has asked Marcus for a short list of what a candidate product would let its team do.

For the AirOps AI Marketing Platform, which is powered by Claude and listed in the Claude Marketplace, AirOps names four things under the heading "What you can do":

- Build an AI content program
- Earn trusted third-party placements
- Amplify influential voices and channels
- Engage key communities

Marcus can put these on the slide as AirOps' own list. The first involves publishing content that closes gaps. The others concern placements on high-impact sites, creator and social content, and participation in forums, Reddit, and review sites.